**When data settings block a model in Claude Code**

Settings for data retention and data sharing can stop Claude Code from using a model, and the wording shows where the cause lies. On Amazon Bedrock, a data retention problem appears as `data retention mode ... is not available for this model`. On Agent Platform, a data sharing problem appears as `Access to this model requires data sharing to be enabled`. A third case calls for switching to a model that is available under zero data retention (ZDR), and its message reads `In order to access this model, your organization or workspace must have data retention enabled`.